**Worked Example: Planning a Job with the LlamaParse Plugin**

An analyst holds a batch of long reports filled with charts and tables and wants Claude to collect figures from them. The analyst has added LlamaParse, a document plugin from the Claude marketplace. Its listing publishes tool names without parameters, so this plan pairs tasks with tools by name.

**Checking the fit.** The LlamaParse listing counts embedded visuals, including charts, images, and tables, among the cases where the service is especially helpful. It says that accurate numbers can be taken from them only with structured visual parsing, and accurate numbers are what the analyst needs.

**Bringing files in.** The plugin's upload tools are `getUploadUrl` and `uploadFileByUrl`. For organizing, it includes `createDirectory` and `addFilesToDirectory`, along with `listDirectories`, `listDirectory`, and `getUserProjects`.

**Sorting the batch.** Suppose that the reports are mixed with other kinds of documents. LlamaParse can classify documents into known types, and the matching tool name is `classifyFile`. A tool called `estimateFileComplexity` is also available.

**Dividing each report.** LlamaParse can split a document's pages into individual sections that have been defined in advance, which corresponds to `splitFile`.

**Getting the content.** Four tools remain in the document-processing set: `parseFile`, `parseWithLiteParse`, `extractFile`, and `generateExtractionConfig`. The analyst passes over `parseWithLiteParse`, since LiteParse, the makers' open-source parser, is described as suited to PDFs without tables or charts. The name `parseFile` matches the task of converting a whole report, while `extractFile` and `generateExtractionConfig` match the task of pulling out selected figures.